**Two requests from a Slack ID to a Claude Tag object**

Your tooling stores the IDs that Slack assigns, and you want the Claude Tag record behind one of them. In the beta Claude Tag API (Claude Enterprise only), plan on two steps.

1. Filter a list by Slack's own IDs: List Slack Workspaces for a workspace, List Slack Channels for a channel.
2. Take the API ID from the returned item and read the object with it.

For the second step, an `slws_` ID goes to Get Slack Workspace and an `slch_` ID goes to Get Slack Channel.